`analyzing-pigment-data` is the skill in the Pigment plugin for Claude that deals with data already present in a workspace. Its description says: "Always use this skill when querying, exploring, or analyzing existing data in a Pigment workspace." The topics it covers include the analysis workflow, query formulation, data concepts, analysis patterns and ambiguity handling.